Close, but never on it: that is how a sheet-music publisher describes the agent that selects individual notes in notation software on a 4K monitor. The pointer reaches the right bar and misses the note head.

With Claude's computer use tool, near misses have three usual causes: the target is very small, detail was lost when a 4K+ source was downscaled, or the aspect ratio was distorted. The `zoom` member addresses them by letting Claude inspect a region at full resolution. It is enabled by default in `computer_toolset_20260801`, so the developer keeps it on and implements it in the application. On the earlier beta `computer_20251124` tool, `enable_zoom` defaults to `false`.

The capture code can help too. Capturing at lower DPI, cropping to the relevant region and preserving the aspect ratio when resizing are all recommended fixes for this symptom.